**I'm on Max and my repo is private. I assumed GitHub permissions automatically keep outsiders out of a Claude Code session I share publicly. True?**

Not by default. On Max, Ultra and Pro plans, the toggle named **Require repository access to view your shared sessions** starts out off, so anyone who has the link and is signed in to claude.ai may be able to open a **Public** session. Turn the toggle on and the cloud sessions you share are limited to recipients who have access to each session's private repositories. The limit is for cloud sessions: people without repository access may still be able to open the link to a Remote Control session. You'll find the toggle on claude.ai under **Settings > Privacy**, by clicking **Manage** next to **Shared Code sessions**.